**Why a CLI-dispatched session has no claude.ai connectors**

A self-hosted Claude Code session created programmatically, for instance by a CLI dispatch, starts without claude.ai connectors, so give it MCP servers another way, such as `claude mcp add --scope user` in the runner image. The session can't fetch connectors itself, as its OAuth token lacks a scope for that. Only interactively created sessions get them, from Anthropic's control plane through server-provided MCP configuration routed via `api.anthropic.com`, and only if the organization has connector delivery enabled. Self-hosted environments are in public beta on Team and Enterprise plans.